**Ran the log check ten minutes after our tester's tool call and saw nothing. Claude Enterprise MCP tunnel, Docker Compose. Did I wait too long?**

Yes, if you used the standard command, because it only reads the last 2 minutes of output:

```bash
docker compose logs --since 2m mcp-proxy | grep "request completed"
```

`mcp-proxy` is the tunnel stack's proxy service, and `request completed` is the message it writes for a finished request. With `--since 2m`, a ten-minute-old line falls outside the window. Ask the member to have Claude call one of the connector's tools again, then run the command within 2 minutes. If a prompt check still turns up no line for that call, treat it as a real failure and find where the request failed.